mgdb, the Claude marketplace plugin for proteins from genomes and metagenomes, lists seven tools whose names refer to Foldseek or AFDB:

```
foldseek_search
foldseek_search_afdb
foldseek_search_esmatlas
foldseek_search_all
foldseek_to_3di
foldseek_afdb_status
afdb_structure
```

They appear in mgdb's tool list together with its other tools, such as `seq_search` and `protein_get`.